Menu planning at a meal-kit company is about to be handed to agents, and the infrastructure team hasn't settled where model requests should go. One engineer favors Anthropic directly, another the company's cloud account, and a third an internal routing service.

All three routes are available with self-hosted Claude Managed Agents, and only there. Its optional choice of inference provider lets the server send model calls to the Claude API, a cloud provider, or your own model gateway.

The choice has consequences. Features such as web tools and fast mode depend on the inference provider, and a `url` source in a user message loads only when the server calls the Claude API with no model gateway. To request access to self-hosting, contact your Anthropic account team.